**Questions and Answers on Anthropic's Claude Code Loops Webinar**

*Who leads the session, and where can it be watched?*
Mark Nowicki of Anthropic's Applied AI team leads "Startup Builds: Getting Started with Loops." The webinar is offered on demand on claude.com, and its subject is loops in Claude Code.

*How many loop patterns does the webinar cover?*
Four. Anthropic's description says Claude Code has four loop patterns, and the session goes through each type to explain how it works and what to use it for. The stated aim is that a viewer can pick the right one based on the job at hand.

*Does the session address loops that never end?*
Yes. One of the three listed learning goals of "Startup Builds: Getting Started with Loops" is how to fix a loop that won't stop. A separate goal covers building a loop that finishes in the first place, which the webinar ties to defining done, setting a budget and adding a checkpoint.

*Is anything provided for use after the webinar?*
Anthropic says attendees take home runnable loop recipes. These are meant to be rerun on the attendee's own codebase, and the description says that this can happen the next day.